**Four misconceptions about Claude Platform cost controls, corrected**

**"Every saving costs some quality."** Only some do. Prompt caching, which caches context that repeats across requests, is a free win: spend falls and output quality is unaffected. Effort is a different kind of lever, a tradeoff in which intelligence is given up to get lower latency and cost. A team can turn on caching for any workload and any model, whereas lowering effort suits the case where costs are too high and quality is fine.

**"Lowering effort is just another way of picking a cheaper model."** The model stays the same when effort changes; the setting shifts the mix of intelligence, latency and cost within it. Choosing a model is the wider decision, made among the members of the Claude family, for example between Claude Haiku 5.5 and Claude Opus 5.5.

**"Prompt caching is a switch with nothing further to learn."** Cache duration is a decision in itself. When a person waits between turns, the developer counts the gaps between requests and picks the duration to match. The page at platform.claude.com/docs/en/build-with-claude/prompt-caching handles three topics: how to set caching up, how long caches live, and how to diagnose them.

**"With caching on and effort low, an agent session is capped."** Those levers reduce spend, but the control that fixes a maximum for a Claude Managed Agents session is the session budget, a hard cap in dollars. Its amount is given in cents: "500" is $5, not $500. A workspace spend limit is a separate control that acts as the backstop for both free wins and tradeoffs.